Intake comes first, then the draft, then sending, and finally the checklist. A payment demand that never becomes a tracked matter goes through these four stages in this order, and so does a cease-and-desist letter that does become one. The sequence, written as intake → draft → send → checklist, is the workflow shape that the litigation-legal plugin in Anthropic's claude-for-legal repository uses for every demand letter.